Reading events from any session in an environment, and posting tool results to any of them, takes just one credential in self-hosted Claude Managed Agents. For that reason the stacks for getting started and for deploying on Kubernetes run every session in its own sandbox and leave that credential outside it, where agent-run code can't use it. A setup that you build yourself should follow the same two practices. The credential is the environment key.